A hedge fund analyst, a private equity analyst, a member of a corporate finance team, an investment banking analyst and a portfolio or asset manager have something in common: each handles financial data and investment analysis as part of the job. Anthropic's solution aimed at these roles is Claude for Financial Services, which assists them with research, analysis and documentation tasks.